A finance team is getting new laptops, and a controller asks how her Claude chats and projects will come along. The company runs Claude Desktop on third-party (3P), which keeps conversations and settings on the device.

A user's data can be moved to a new device in two ways: with an export or with a copy. For the export route, the administrator turns on export and import with two settings under `claudeAiImport`, named `enabled` and `exportEnabled`. With `exportEnabled`, users can export their data to a zip file, and with `enabled`, they can import data. The two depend on each other in one direction: `exportEnabled` works only when `enabled` is on, so turning on `exportEnabled` alone doesn't give the controller an export.

The administrator turns on both and tells the team that the zip file isn't encrypted and should be kept private.